A company with two Anthropic organizations might hope to share a single bucket between them, but a bucket should be planned for just one organization. The company should also line up its own people to review Safety Cases, because bringing a bucket requires turning off Anthropic Human Review. Both conditions come with customer-owned storage, a setup step of the Enterprise Frontier Safeguards (EFS) beta on Claude Platform.